A Claude Cowork cloud session, which runs on Anthropic's servers, can read and write local files under three conditions. The files must be in folders that the user has connected, the Claude Desktop app must be open on that computer, and access follows the permissions already set. Closing the desktop app does not stop the session: it keeps running but can't reach the local files.